**Q: I've been assuming that one Claude skill can drive several MCP servers, and that skills and servers don't need to be paired one to one. Correct?**

Correct. Anthropic's article "Extending Claude's capabilities with skills and MCP servers" says a single skill can orchestrate multiple Model Context Protocol (MCP) servers, and a single MCP server can support dozens of different skills. It credits this to the separation of roles: MCP servers supply connectivity to external systems, skills supply domain knowledge and workflow logic, and keeping them apart makes the architecture composable. Two practical consequences follow in Anthropic's account. When a team adds a new connection, its existing skills can incorporate it. When a team refines a skill, the refined version works across all of its connected tools.